An insurance claims workflow lets a supervisor approve or reject a step while the agent is working. The application injects the verdict, such as "Approved up to the repair estimate", as a system message directly after the results of the agent's tool calls. On Claude Opus 5.6, the agent sometimes carries on as though no verdict had arrived.

The position of the message explains it. In a system message placed right after tool results, Claude Opus 5.6 might ignore text such as a decision or a handoff note. The remedy is to open the system message with a line that introduces the text. The claims application could word its message like this:

```text
The following is the supervisor's decision on this claim.
Approved up to the repair estimate.
```

A handoff note passed in that same position should get an introductory first line too.